**One of our federation rules is enabled for three workspaces. I figured the token it mints works across all three at once. Correct?**

It doesn't. In the Claude API, the OAuth access token that a federation rule mints is scoped to a single workspace, and that workspace must be one where the rule is enabled. A federation rule is the authorization rule that binds an external OIDC identity to Anthropic. When the rule is enabled for more than one workspace, as yours is, the caller chooses which workspace the token is for at exchange time. Enabling the rule in three workspaces gives the caller three options to pick from, and each token still covers only the one chosen.